**Does `is_private: true` mean only the creator can see the project?**

*I've been reading that flag in the Claude Compliance API as "creator only". Correct?*

Not quite. In the response from `GET /v1/compliance/apps/projects/{project_id}`, `is_private` set to true means the project is accessible to its creator and also to any specified collaborators. Set to false, it means every member of the organization can see the project.

One case is fixed. If `is_coordinated` is true, which marks a project whose conversations are remote sessions instead of chats, `is_private` is always true. You will therefore only find `is_private: false` on projects where `is_coordinated` is false.